A request body longer than the hook's body limit reaches a request hook only in part, yet the self-hosted Agent Proxy in Claude Code sends the complete body onward. A request hook is the executable that blocks or answers requests ahead of Anthropic's check, and a rule in it that inspects bodies can't see the portion that was cut off. Such a rule should block the request. The hook detects the case from its environment, where `CLAUDE_AGENT_PROXY_BODY_TRUNCATED` equals `1`.